An engineering manager whose organization has many workspaces wants to know which teams' activity flows to each trace collector. Before writing a report, he needs to know how that coverage is recorded.

The Anthropic Terraform provider's `anthropic_telemetry_destinations` data source records it in each item's read-only `workspaces` block, which says which of the organization's workspaces the destination covers. The block has three nested attributes: `all`, `exclude` and `include`.

These names match the coverage rule used by the data source's optional `workspace_ids` filter. A destination covers a workspace when its type is `all`, when its `include` list has the workspace, or when its `exclude` list doesn't have it. To see only the destinations covering a given team, he can pass that team's `wrkspc_...` ID in `workspace_ids`, which takes at most 100 IDs.